**Chart image at a fixed URL, overwritten as new data comes in. Long conversation with Claude Sonnet 5.6. Safe, since the link never changes?**

No, a stable link doesn't protect you. Claude Sonnet 5.6 has preserved thinking, so the Claude API runs a prefix check, which confirms that the content before Claude's earlier thinking is unchanged. For a file given by URL, that check looks at the bytes the API fetched. Once the chart is overwritten, the fetched bytes differ from the ones Claude's thinking followed, and the request can get a 400 error.

Send the image as a `file_id` or as base64 instead. Make that choice on the very first request that includes the file, and keep sending it the same way afterward.